**What is inside `chat_cowork_unified_metrics` when I pull connector analytics?**

That object comes from the Claude API's Get Connector Usage endpoint, `GET /v1/organizations/analytics/connectors`, which is available on the Claude Enterprise plan and needs an API key with the `read:analytics` scope. It holds two parts. `chat` reports a connector's use in chat conversations, and `sessions` reports its use in Cowork sessions. Each part counts only activity recorded while members had Chat and Cowork unified turned on, meaning Cowork's features inside claude.ai chat.

```json
"chat_cowork_unified_metrics": {
  "chat": { "distinct_conversation_connector_used_count": 0 },
  "sessions": { "distinct_session_connector_used_count": 0 }
}
```

The object is optional. Where Chat and Cowork unified is not available, the response omits it, so your parser should tolerate its absence.